**When an unattended job can't use a tool that works by hand**

Release engineer Olga runs Claude Code overnight with the `-p` flag to update tickets. The step that posts to the tracker is denied every night, although the same request works during the day once she approves a prompt.

The cause is an organization control on a claude.ai connector, an MCP server connected through claude.ai. Her organization set the posting tool to `ask`, which calls for approval on every call. In a `-p` run with nothing to answer the prompt, Claude Code denies the call instead of prompting. It does the same in the `dontAsk` permission mode.

Moving the job to a cloud scheduled task doesn't guarantee the step either: such a task can run without a tool set to `ask` instead of waiting for approval. Olga can keep that step in a session where she answers the prompt herself.